A junior systems administrator at a logistics firm finds ready-made files for rolling out Claude Code settings to company devices. His manager asks whether he can push them out unchanged and whom to blame if something in them turns out wrong.

The README for the MDM deployment examples in the anthropics/claude-code repository answers this with a warning: "These examples are community-maintained templates which may be unsupported or incorrect. You are responsible for the correctness of your own deployment configuration."

The administrator therefore treats the Jamf, Iru (Kandji), Intune and Group Policy templates in `examples/mdm` as drafts. He reads each file, adjusts it to the firm's needs, and owns the result. The same README suggests testing on a single machine before deploying to a fleet, which gives him a way to catch mistakes early.